`~/.claude/themes/`, the folder for custom theme JSON files, is watched by Claude Code. Adding a file there or changing an existing one triggers a reload, so edits made in your editor apply to a running session without a restart. There is one exception to keep in mind: if your first theme file doesn't appear in the `/theme` list, restart Claude Code once.